A platform administrator at a publishing house notices that an editing agent started behaving differently on Tuesday afternoon. Three colleagues can change the session's settings, and nobody remembers touching them.

The session's event history answers this in Claude Managed Agents on Amazon Bedrock (beta API). Whenever a session update changes at least one field, the service emits a `session.updated` event. Its `processed_at` is the time the update was applied, and its `sent_by` identifies the caller that made it. `sent_by` is null when no caller was recorded, so a name is not guaranteed.

The new configuration applies from the next turn. When lining up the timestamp with the change in behavior, the administrator should look at the turn that follows the update. This List Events request returns the newest updates first:

```
GET /anthropic/v1/sessions/{session_id}/events?types[]=session.updated&order=desc
```